Three `anthropic-ratelimit-requests-*` headers on Claude API responses describe the request rate limit. `anthropic-ratelimit-requests-limit` is the maximum number of requests allowed within any rate limit period. `anthropic-ratelimit-requests-remaining` is the number of requests left before being rate limited. `anthropic-ratelimit-requests-reset` is the time, in RFC 3339 format, when the request rate limit is fully replenished.